**Which chat tools the productivity plugin covers**

For team messaging, Slack is the tool whose server comes included with Anthropic's productivity plugin, found in the knowledge-work-plugins GitHub repository. Microsoft Teams and Discord appear in the plugin's connector table as other options for the same purpose. All three fall under one category, chat, which the plugin's files refer to with a placeholder meaning the chat tool the user has connected: `~~chat`.